A freelance web developer is about to let Claude help set up Anthropic's computer-use-best-practices demo from the claude-quickstarts repository. Her secret key sits in a settings file in the project folder, and she wonders whether it will end up printed in the chat.

The demo's `first-run` skill, the written instructions Claude follows to guide a new user's first run, forbids that. It tells Claude never to read the contents of `.env`, the file that holds the API key. Claude is not to `cat` the file, `grep` it without `-q`, open it with `Read`, or display it in any other way.

The stated reason is that the user's API key must never appear in the conversation or in Claude's context. Claude is told to check only for the key's presence.